A mistyped ID and a lack of access can produce the same codeless `404` in the Claude Tag API, a Claude Enterprise-only beta. Work through it in order. If the call sets up a channel, verify the channel setup conditions. Then send a request with identical key and headers that mentions no resource: the unfiltered list of your workspaces. Success (`200`) tells you to correct IDs in the path, query or body. Another `404` implicates the beta header or your organization's enablement, and a different status needs fixing before you continue.